`references/learning-commons-kg.md` is the file that Anthropic's `k12-lesson-plan-creation` skill sends Claude to when it grounds a social studies lesson in standards and the Learning Commons Knowledge Graph is connected. Claude is to use that file's Social Studies section. The Knowledge Graph is a Claude connector that gives access to academic standards across all 50 states. Without the connection, the skill has Claude proceed from best knowledge and add a disclaimer footer.